**`report.html` is a reserved name**

`report.html` belongs to the report builder in the `claude-api` skill's eval and hillclimb tooling, and no custom page takes that name. A custom page is a single self-contained `.html` file with a name of its own. It is stored in the flow directory with the script that builds it beside it. When the inputs review happens before a flow directory exists, the directory is created so the page has a place to go.